**Overnight jobs that never continue themselves**

A product-catalog company writes long descriptions with Claude from a Go service. Live requests that pause get finished without any extra code, yet the overnight bulk jobs stay paused, and so do the chat requests where the service fills in the `Thread` field directly.

The live requests benefit from the SDK's automatic resuming for Resumable Messages, a beta feature in which a paused turn continues from a token. Automatic resuming leaves out three kinds of request:

- Token counting.
- The Message Batches API.
- Requests that set `thread` without the SDK's thread helper. The field is named `Thread` in the Go and C# SDKs.

For the chat path, the developer can adopt the thread helper, which resumes a turn under automatic resuming, or send the token in a continue request on the thread. For the bulk jobs, the service reads each paused result's token and sends it back in a new batch.